**Elixir LS plugin for Claude Code: what has to be on my machine first? And is Homebrew the only way to get the server?**

Elixir and Erlang must both be installed as prerequisites for the Elixir LS plugin. Homebrew is not the only route to ElixirLS, the language server the plugin integrates with Claude Code. It is one of three. With Homebrew, the command is:

```
brew install elixir-ls
```

ElixirLS can also be installed via Nix, or it can be built from source. Whichever method you choose for the server, the requirement for Elixir and Erlang stays the same.